Calling `_additionalProperties()` on a response in the Anthropic Java SDK yields a map from property names to `JsonValue` objects, covering the response properties that aren't documented. A normal `get` with the property's name then pulls out one entry.

```java
import com.anthropic.core.JsonValue;
import java.util.Map;

Map<String, JsonValue> additionalProperties =
    client.messages().create(params)._additionalProperties();

JsonValue secretPropertyValue = additionalProperties.get("secretProperty");
```

`JsonValue` is the SDK's class for a JSON value and is imported from `com.anthropic.core`. The variables `client` and `params` stand for an `AnthropicClient` and a `MessageCreateParams`, and `"secretProperty"` is a placeholder name.